Anthropic's calls to your AWS KMS key on Claude Platform on AWS send only the source ARN. That shapes what you put in the key policy for a customer-managed encryption key (CMEK): the policy conditions on `aws:SourceArn`. If you plan to tighten it further, two kinds of addition are off the table. One is any restriction based on IP addresses, and the other is the `aws:SourceAccount` condition.